After revoking Anthropic's permissions on an Amazon S3 bucket, the developer of a property manager's maintenance-ticket sorter opens the bucket expecting it to be empty. Some files are untouched, while others keep disappearing on a schedule.

Both observations fit how customer-owned storage works under Enterprise Frontier Safeguards (EFS, in beta). Removing Anthropic's access means removing the bucket's IAM roles, and that step doesn't clear out any data. Sealed Safety Data remains in the bucket until its owner deletes it.

The vanishing files are a separate matter. Where a bucket holds Transcripts and Safety Cases, its lifecycle rules go on expiring those files until someone changes the rules. The developer has two decisions to make: delete the remaining Sealed Safety Data when it is no longer wanted, and edit the lifecycle rules if the Transcripts and Safety Cases should stop expiring.